**Q: Am I right that when Anthropic talks about "data staleness" in analytics agents, it covers more than old rows in a table, like definitions and schemas shifting too?**

You are. In its June 3, 2026 article "How Anthropic enables self-service data analytics with Claude", Anthropic defines data staleness broadly: data sources, business definitions and schemas all change constantly. As they do, both the assets and the agent's knowledge go stale, and they start returning answers that are subtly wrong. The authors list staleness as one of three failure modes behind an overwhelming majority of inaccurate responses from analytics agents; the other two are concept-to-entity ambiguity and retrieval failure.